**Q: We wrote new deny rules and want real traffic hitting them for a while with no users getting blocked. Can Inference hooks do a dry run?**

That is the job of **Shadow mode** in Claude Enterprise Inference hooks. Turn **Enforce verdicts** on and set **Mode** to **Shadow mode**. Your AI security server then receives whatever you chose to check and returns its allow or deny verdicts, but a deny blocks nothing.

Both settings matter: with **Enforce verdicts** off, the server is never contacted, so your rules see no traffic at all. Also, although **Shadow mode** sits in the same dropdown under **Failure handling** as **Block the request** and **Allow the request**, it is a rollout tool and not a failure policy. To have denies take effect, pick one of those other two.